**List Plugins and Get Plugin (Claude API, beta)**

List Plugins is the Claude API's beta endpoint for listing the Plugins created under an organization, newest first. It covers both kinds of plugin marketplace, the places where Plugins live: the organization's own plugin marketplaces and members' personal plugin marketplaces. Its companion, Get Plugin, retrieves a single Plugin by ID.

```http
GET /v1/organizations/plugins
GET /v1/organizations/plugins/{plugin_id}
```